Tunnels are found at the top of the list when you add an MCP server to a new Claude Managed Agents agent in the Claude Console. A given MCP tunnel (Claude Platform, research preview) is there only if it has an active CA certificate and belongs to the workspace chosen in the sidebar's workspace picker. With the right workspace selected, open the Create session dialog box, click **MCP server** under **MCP servers**, and choose the tunnel from the **Select a server** dropdown menu.